Editing a profile's workspace in the Anthropic CLI (`ant`) and then seeing the old workspace's resources is expected: the token on that saved login was issued earlier and is not rebound by a config change. Logging in again under the same profile with `ant auth login` mints a token for the new target. The edit itself, whether to `workspace_id`, `base_url` or `organization_id`, needs an existing profile, because the command involved never creates one. That command is `ant profile set`:

```sh
ant profile set workspace_id wrkspc_01... --profile staging
```